The `cold-start-interview` skill of the litigation-legal plugin, published in Anthropic's anthropics/claude-for-legal repository, gives Claude three instructions for walking through the interview sections. Claude is to offer defaults, to capture any freeform overrides the user supplies, and to ask for seed documents at each section. The request for documents is meant to be non-pushy, and it comes with a note to the user that sharing them sharpens every downstream skill in the plugin.